**Q: I run IT for a small team on Claude Code. Is there a way to stop one particular MCP server from loading, even one that came from our own managed config?**

Yes. Add it to the `deniedMcpServers` setting, which is Claude Code's denylist for MCP (Model Context Protocol) servers. When the entry sits in managed settings or user settings, it blocks any matching server that Claude Code loads itself. That reach includes servers defined in a deployed `managed-mcp.json`, servers listed under `managedMcpServers`, and the claude.ai connectors that Claude Code fetches on its own.

```json
{
  "deniedMcpServers": [
    { "serverName": "filesystem" }
  ]
}
```

With this in your managed or user settings, a server named `filesystem` is blocked.